**Stacking and spacing elements in a Claude Code mod**

To stack interface elements vertically or set them side by side, a Claude Code mod wraps them in a `Box` and picks `'column'` or `'row'` for `flexDirection`. Nesting combines the two directions. In the JavaScript below, the outer column leaves a blank row between its children with `gap: 1`, and the inner row separates its words by four columns with `columnGap: 4`:

```javascript
Box({
  flexDirection: 'column',
  gap: 1,
  children: [
    Box({
      flexDirection: 'row',
      columnGap: 4,
      children: [Text({ children: ['a row'] }), Text({ children: ['of items'] })],
    }),
    Text({ children: ['Plain text'] }),
  ],
})
```